**`cmek_key_disabled` and `sandbox_egress_restricted` errors**

`cmek_key_disabled` and `sandbox_egress_restricted` are error codes that List Project Tag Keys (`GET /v1/organizations/apps/project_tag_keys`) in the Claude Admin API can return. `cmek_key_disabled` comes with HTTP status 400, and `sandbox_egress_restricted` comes with HTTP status 403. Each code is the value of `error.details.error_code` in the response body. The endpoint can also return the general HTTP errors that apply to any method. It is in beta for eligible Claude Enterprise organizations.